**Q: Nutrient DWS in Claude Desktop: which tools do I get?**

Five. The Claude marketplace listing for Nutrient DWS, a local Claude Desktop extension for document processing with Nutrient, names these tools:

- `document_processor`
- `document_signer`
- `ai_redactor`
- `check_credits`
- `sandbox_file_tree`

The names of the first three line up with the plugin's stated purpose, which is to process, sign, redact, and transform documents. The last one, `sandbox_file_tree`, shares a term with the sandbox directory, the user-selected folder from which the extension reads files. All five come from the same extension, which runs as a stdio MCP server.